**Architecture decision record: observe history edits in our own client layer**

*Status:* accepted (illustrative).

*Context.* Our gateway calls Claude Fable 5.2 through the Claude API with `thinking.block_binding.prefix_mismatch_behavior` set to "error". On this model a replayed `thinking` block must match the conversation that produced it. The gateway counts tokens before each Messages call, and `/v1/messages/count_tokens` enforces the same check. A mismatch therefore reaches us first from the counting call, as the same 400 that `/v1/messages` would return, accompanied by the diagnosis header when that header is present.

*Option A: rely on the diagnosis header.* `anthropic-thinking-prefix-mismatch` gives useful hints, but Anthropic has not published it, it may change or stop without notice, and streamed responses can miss it. Rejected as the primary signal.

*Option B: hash the bound parts ourselves.* Before sending, the gateway hashes three things: the canonical `system`, the `tools` keyed by name, and the `messages` up to each replayed thinking block. Comparing these digests along a conversation reveals the request at which something changed, with or without the header. Chosen.

*Decision.* Each request writes one record with:

- conversation id and turn index
- how many thinking blocks the request replays
- each entry of `input_transformations`, the response array reporting dropped blocks
- the diagnosis header, if it arrived
- HTTP status, plus the error text for a 400
- request id
- the three-part digest

This is the same set that the replay script `drop_block_probe.py` keeps, so production records and test records can be compared.

*Consequences.* The digest is computed before the counting call, because a 400 there is where a broken conversation first shows up in our pipeline.